While debugging a data-cleaning agent, Noor notices messages in the stream that hold neither user text nor a reply from Claude. She has searched for a dedicated Python class for each kind and found none for some of them.

The Python Agent SDK delivers these as `SystemMessage`, a dataclass for system messages with metadata:

```python
@dataclass
class SystemMessage:
    subtype: str
    data: dict[str, Any]
```

`subtype` is a string naming the kind of message, and `data` is a dict holding its metadata. Any subtype that has no dataclass of its own arrives as `SystemMessage`, so Noor checks the type first and then branches on the string:

```python
if isinstance(message, SystemMessage):
    print(message.subtype, message.data)
```

One example is the `session_state_changed` subtype, enabled by setting `CLAUDE_CODE_EMIT_SESSION_STATE_EVENTS=1`. It arrives as a `SystemMessage`, and its state is read from `message.data["state"]`.